Some GitHub Actions jobs may be unable to run on the egress-firewall runner or in auto permission mode. The CLAUDE.md of anthropics/claude-agent-sdk-typescript does not let coding agents handle that by skipping the hardening check or making it weaker. Its procedure is to record the job, with the reason, in the exemption table that matches the protection it cannot meet. Those tables are in `.github/scripts/check_workflow_hardening.py`.